**`uname -a` as evidence of where a self-hosted agent's tools execute**

`uname -a` prints a description of the kernel on the machine that runs it, which makes it a useful test for Claude Managed Agents (beta) self-hosted sandboxes. Send the session the task `Write the output of "uname -a" to hello.txt in your working directory.` and then read the file on the worker host. Seeing your own host's kernel described there means that the tool calls ran on that host. These paths assume the worker was started with `--workdir /workspace` on Linux or `--workdir ~/workspace` on macOS.

```bash
# Linux
cat /workspace/hello.txt

# macOS
cat ~/workspace/hello.txt
```